Complex projects sometimes call for a deep investigation of one topic over several steps, drawing on both web sources and internal data. The Claude feature built for that job is Research, which runs those extensive searches automatically. The trade-off is time and usage: expect a longer wait, and possibly more messages consumed, than with enterprise search, the quick-lookup "Ask Your Org" project on Team and Enterprise plans.